**Pre-launch checklist for a screenshot assistant on the Claude API**

The product lets users paste a screenshot and ask Claude a question about it. These items are signed off before traffic is turned on.

1. **Uploads are validated.** Vision, the image input feature of Claude Platform, supports specific formats and has size limits. The upload handler checks files against the list at `https://platform.claude.com/docs/en/build-with-claude/vision.md`.

2. **Image cost is estimated at real resolutions.** An image's token cost depends on its resolution, so the forecast uses screenshots as large as the ones users will actually send.

3. **The stop reason is read.** A response from the Create a Message endpoint carries a stop reason along with its other fields. The application logs it and handles the values listed at `https://platform.claude.com/docs/en/api/messages/create.md`.

4. **Token counts are recorded.** The same response has a `usage` object, which includes cache token counts and thinking token counts. These are stored for every request.

5. **Streaming events are covered.** If the interface streams answers, the parser is tested against the streaming event types named in that same endpoint reference.

6. **Peak load fits the limits.** Rate limits on the Claude API differ by tier and by model. The expected peak is compared with the current figures at `https://platform.claude.com/docs/en/api/rate-limits.md` for the tier and the model in use, and the comparison is repeated if the team switches models.

7. **The API version is written down.** The Claude API is versioned. The runbook notes the version in use and links to `https://platform.claude.com/docs/en/api/versioning.md`, where each version has a migration guide URL.